Kwame has exported a month of chat logs from a furniture store's support agent and wants to paste the best ones straight into test files.

The logs are the right raw material. According to the Baseline step of Anthropic's single-agent-loop-kit, real transcripts are the best source of eval tasks, and recorded production events that can be replayed are the best source of realistic state.

Pasting them as they are is the part the step rules out. Each real request must be rewritten onto the test accounts and records before it becomes a task. Real names, order numbers and addresses do not go into task files or traces, and they would not exist in a sandbox anyway. A customer's question about a late delivery keeps its substance, but Kwame's task version refers to a test account and a test order.